**Which section is Home in? I've gone through Organization, Spend, People and the rest of the new Claude settings menu and it isn't in any of them.**

Home isn't inside a section. In the new Organization settings menu on Claude's Team and Enterprise plans, it is placed above the sections, so look higher in the menu than the Organization, Spend, People, Products, and Library names. That placement applies only if your organization has Home, which not every organization does. Where Home is present, it is also the place to see notifications and requests. Where it isn't, select the bell at the top of the page for those.